**TTFT and TTLT as optimization targets**

Time to first token (TTFT) is the wait before any response appears, and time to last token (TTLT) is the wait for the entire final response. The Claude Cookbook's latency optimization notebook assigns TTFT to a conversational voice agent such as a phone line, because the caller sits in silence until the agent responds. It assigns TTLT to a chat agent, where the app can show that the agent is working and the user expects a full result, which makes a slightly longer wait acceptable.